**Q: Which tools does the ZipRecruiter plugin for Claude expose?**

Its listing in the Claude marketplace on claude.com names exactly one under the "Tools" heading:

```
search_jobs
```

No other tool name appears there. The listing's description of the plugin covers searching ZipRecruiter jobs by title or location, then narrowing the results by salary, distance, remote or work from home, part time or full time, and date posted. It also describes applying in the chat after you sign in to or create a ZipRecruiter account, but `search_jobs` is the only tool it identifies by name.